**`ant beta:agents create` in the Eval-Driven Agent Development workshop**

`ant beta:agents create` is the `ant` CLI command with which the Eval-Driven Agent Development workshop in anthropics/cwc-workshops creates its Claude Managed Agent. The YAML definition is piped in:

```
ant beta:agents create < ./resources/agent.yaml
```

The `id` and `version` from the output are then inserted as extra keys at the top of the YAML file:

```diff
+ id: agent_abc123...
+ version: 1
  name: workshop-pptx-01-polish
```

In addition, `AGENT_ID` and `ENVIRONMENT_ID` are updated in `src/create-slides.ts`.